**Do I have to write my own focus ring for the Claude button, or does it come with one?**

It comes with one. The CSS for the Claude sign-in and Linked billing buttons, part of the Claude Platform OAuth beta, includes a `:focus-visible` rule:

```css
.claude-button:focus-visible {
  outline: 2px solid var(--claude-button-text);
  outline-offset: 2px;
  box-shadow: 0 0 0 2px var(--claude-button-fill);
}
```

The outline is 2 pixels thick, uses the text color, and sits 2 pixels out from the button. The `box-shadow` draws a 2-pixel ring around the button in the fill color. On the light button that means a `#141413` outline with a `#FFFFFF` ring. The focus outline keeps its size when you resize the button through `font-size`.